A translator copies a plugin description out of a word processor and names the plugin `My_Plugin`. The text looks clean on screen, yet the marketplace check rejects both the description and the name.

The rules come from the `validate-plugins` GitHub action in `anthropics/claude-plugins-community`, which calls its numbered policy rules invariants. Invariant I10 forbids hidden Unicode in `name` and `description`: zero-width characters, the byte order mark (BOM) and bidi controls. Invariant I11 requires `name` to match this pattern:

```
^[a-z0-9][a-z0-9-]{1,63}$
```

The pattern allows a lowercase letter or digit first, followed by 1 to 63 lowercase letters, digits or hyphens. Capital letters and the underscore rule out `My_Plugin`, while `my-plugin` fits. The translator strips the hidden characters from the description and renames the plugin.